**Times agree, but the attestation is not in effect**

A Security posture attestation can have an `attested_at` equal to the `created_at` of your newest stored `attested`, `changed`, or `renewed` activity and still not be in effect. The sign is a `state` of `review_due`, `check_passing`, or `setting_changed` in the Compliance API endpoint response. Each new state calls for one action, taken with no activity in hand, and going back to `in_force` starts the count over. The daily check files this under row 5 as Expected.